**Three stages of the multisession software development pattern**

The multisession software development pattern organizes how an agent uses the Claude API's memory tool, which stores persistent files under `/memories`, across a long project. It has three stages:

1. **Initializer session:** creates the memory files before any substantive work starts.
2. **Subsequent sessions:** each one opens by reading those files.
3. **End-of-session update:** before finishing, a session writes into the progress log what it completed and what remains.

The third stage gives the following session an accurate starting point.